**The Detected label in the custom connector dialog**

**Detected** is the label Claude puts on the sign-in choice when it has been able to read a Model Context Protocol (MCP) server's settings while you add that server as a custom connector by URL. In that case Claude selects the settings for you. Keep options marked **Detected** unless the server's documentation says otherwise, and still enter any credentials the server needs.